An operations engineer keeps a local mirror of his company's claude.ai chat list and refreshes any row whose last-changed time has moved. A colleague renamed a conversation yesterday, and the mirror still shows the old title.

This matches how the Compliance API's List chats endpoint, `GET /v1/compliance/apps/chats`, defines `updated_at`, the last update timestamp on each chat. It changes in three cases: the chat receives a new message, the chat is moved into or out of a project, or the chat is deleted in claude.ai. Other edits, renaming included, are not guaranteed to change it.

Incremental polling with `order_by=updated_at` (org-wide queries only, omitting `user_ids[]`) follows the same rule and is not guaranteed to return a chat again after a rename. He can rely on `updated_at` for messages, project moves and deletions, but not for keeping `name` current.